ai-visibility-citation-map, a skill in the AI Visibility - Automations.app plugin, analyzes visible citations and linked source domains. Its description in the Claude marketplace on claude.com adds that it keeps three things separate: attribution, mention and actual support. Citations are one of the areas that the plugin's listing names for its 14 evidence-based skills on visibility across AI assistants.